The Affinity plugin for Claude supports three kinds of work, according to its marketplace listing. Users can search contacts, companies and deals. They can prepare for meetings with their actual notes and interaction history. They can also update records as deals progress, all from within Claude once their Affinity data is connected.